Switching from one Claude model to another does not cost a developer the ability to filter the sites that web tools reach. What decides support is the platform and the API: the Messages API is Available everywhere the feature is offered, and Managed Agents is in Beta on the Claude API, Claude Platform on AWS, and Claude Models on Google Cloud (Anthropic managed). In each of those cases, web domain restrictions on `web_search` and `web_fetch` cover all models.